`v2_sources.md` is a reference file for the invoice-chase skill in Anthropic's Small Business plugin. It brings more accounts-receivable sources (the ledgers and payment processors that hold unpaid invoices) into scope and leaves the approval gate as it was. Among the things it lists as not changing is this rule for Claude: "Nothing sends without explicit approval, one batch at a time".